**Forum thread: "My token counts don't match the text I got back"**

**Original post.** I'm trying Resumable Messages (beta) on the Claude API. One turn paused, I sent a request to resume it, and I had to retry once. Am I paying twice for the same words?

**Reply 1.** You aren't paying twice for them as output. A piece of output is added to `output_tokens` once, however many requests the turn takes. You do pay for it again in a different category: whatever earlier output the model sees on a resuming request is charged as input.

**Original poster.** Where does that show up?

**Reply 1.** That depends on the block. The incomplete block, meaning the one that was unfinished at the pause, goes into `input_tokens`. If you use prompt caching, complete blocks up to a cache breakpoint appear as cache writes or cache reads.

**Reply 2.** Count the retry as well. Billing covers every request of the turn that the API serves, and a retry it serves is one of those.

**Original poster.** A different turn was refused on the resuming request. Is that one free?

**Reply 2.** Look at when the refusal came. If the API had already begun replaying the incomplete block, you owe that request's input plus whatever new output it produced. The charge follows the rates for a refusal partway through the response, and the refusal category doesn't alter that.

**Reply 3.** Refusals can add an output cost too. If another model starts the refused text again, two models have each produced output, and you pay for both.